**A good response is not proof of a credit**

The fallback model answered, no error came back, and yet the credit from the refusal's token may not have been given. Confirming it takes a look at the response's usage data. A status of `not_applied` means some check failed, the accompanying `reason` identifies which one, and a corrected attempt inside the 5-minute window can often still redeem. The field to read is `usage.fallback_credit.status`, part of the fallback credit beta on Claude Platform (`fallback-credit-2026-07-01`).